Dmitri's agent runs a similarity query and a keyword query separately, and his Python glue code interleaves the two lists by hand. The merge logic has grown messy.

MongoDB can do that merge itself. The Claude Cookbook's MongoDB Atlas recipe for Claude Managed Agents builds hybrid search with `$rankFusion`, which requires MongoDB 8.0 or later. Its `build_rank_fusion_pipeline` places a "vector" pipeline (`$vectorSearch`) and a "lexical" pipeline (`$search` plus `$limit`) under `input.pipelines`. The server runs both and fuses them by reciprocal rank in a single aggregation. Sizing comes from `k`, the number of results wanted:

```python
candidates = max(50, k * 10)   # numCandidates for $vectorSearch
per_branch = max(k * 4, 20)    # results taken from each branch
```

After fusion, `{"$limit": k}` trims the output. With `k=5`, Dmitri gets 50 vector candidates, 20 results per branch and 5 fused hits, which his custom tool returns to the agent.